`cmek_key_unreachable` is the Claude Messages API error that means Anthropic can't reach your key management service (KMS). It differs from `cmek_key_disabled` and `cmek_key_network_blocked`, which mean that the KMS refuses Anthropic. These errors are how you read a test request in a workspace that uses a customer-managed encryption key (CMEK). A successful request is ambiguous: the key works, or it stopped working less than an hour ago. Requests can succeed for up to 1 hour after a key stops, so send a successful one again an hour after the `external_key.failed` organization webhook event (beta).